**`/hooks` shows no hooks configured**

*I added hooks to a settings file, with a few comments so my teammates understand them, but `/hooks` in Claude Code shows nothing. Ideas?*

The comments are a likely cause. The settings file must be valid JSON, and neither comments nor trailing commas are allowed, so remove both.

Next, confirm that the file is in the correct location:

- `.claude/settings.json` holds project hooks.
- `~/.claude/settings.json` holds global hooks.

Claude Code normally picks up the corrected file automatically. If the hooks haven't appeared in `/hooks` after a few seconds, restart the session to force a reload.